**The `--teammate-mode` flag**

`--teammate-mode` sets the display mode of a Claude Code agent team for a single session. The display mode determines whether teammates run inside your main terminal or in split panes. With `auto`, they get split panes inside tmux or iTerm2 and run in-process elsewhere. The flag is experimental, like agent teams themselves, and `claude --help` doesn't list it.

```bash
claude --teammate-mode auto
```